**Creating the /incident-review skill in Claude Cowork**

`/incident-review` is a skill you make yourself in Claude Cowork by saving the work done in an incident review task. First tell Claude your own rules for the task, such as your tone guide and your SLA-credit language (SLA stands for service-level agreement). Then ask:

```
Make what we've done in this task so far into a skill called /incident-review.
```

Review the skill, and save it if Claude hasn't already. From then on it runs with your standards.